A volunteer who runs information evenings for prospective foster parents hears one complaint again and again: getting licensed takes months. She wants to know whether better software has shortened that wait anywhere. Anthropic's customer case study on Binti, a technology company that helps child welfare agencies and has integrated Claude into its platform, puts a figure on it.

One of the two headline results in that case study is a "20% reduced timeline". Family licensing timelines were cut from 110 days to under 90 days. The other headline concerns home visit report writing, which fell from 3-4 hours to under 2 hours. When she repeats the licensing result, the accurate version is a starting point of 110 days, an end point of under 90 days, and a 20% reduction as Anthropic's Binti case study headlines it.